The session sandbox in Claude Managed Agents (beta) is the environment where an agent reads and processes the files mounted for it, and it accepts any file type. Typical inputs are source code (`.py`, `.js`, `.ts`, `.go`, `.rs`, and others), data files (`.csv`, `.json`, `.xml`, `.yaml`), documents (`.txt`, `.md`), archives and binary files. These categories are examples rather than a closed list. Files reach the sandbox by being uploaded through the Files API and then mounted, except on Amazon Bedrock, where sessions get files without the Files API.